A thermal engineer named Kofi lists five dimensions of a heat sink and five values for each. He pictures a couple of dozen versions and asks Claude to get going.

The real total is 3,125 combinations, since five parameters at five values each multiply together. The design-space-explore skill in the Claude for Manufacturing plugin, which generates CAD variants in Autodesk Fusion, guards against that surprise. Before generating anything, it tells Claude to confirm the variant plan with the engineer: which parameters, which ranges, which step or sampling strategy, and the resulting variant count, stated plainly. Claude is to show the count and get an explicit yes before the batch runs. The skill calls generating 200 variants nobody asked for "the obvious failure." Kofi sees the figure 3,125 first and can narrow his plan before agreeing. The step points to `reference/variant-generation.md`.